**Q: I remember that a broken schema in the Claude Agent SDK just gets skipped and the agent replies in plain text. I've been treating that as my fallback. Is it still safe to count on?**

No, that was the behavior before v2.1.205. In those earlier versions, an invalid structured output schema was silently ignored and the agent returned unstructured text. From v2.1.205 on, a schema that isn't valid JSON Schema makes the run fail at startup, and the error names the problem.

The schema in question is the `schema` value that you pass in `outputFormat` (TypeScript) or `output_format` (Python). Code that expected free-form text after a schema mistake now gets a failed run, so read the error message and correct the schema.